A request to read a 4GB log file is the scenario Anthropic's guidance gives for why local MCP servers need resource limits, warning that Claude may ask for exactly that. File reads, directory listing entries, search matches and anything else unbounded should all have a cap. In the sample code, a file larger than the limit produces a message stating its size in bytes, followed by `buf.subarray(0, MAX_BYTES).toString("utf8")`. The limit there is `const MAX_BYTES = 1_000_000;`, as shown in `local-security.md` of the `build-mcpb` skill.